**MCP servers, plugins or tool limits missing after a Claude Code resume**

If MCP servers, plugins, extra directories, extra settings, fallback models or tool restrictions that you set at launch are gone from a resumed Claude Code conversation, the cause is that Claude Code doesn't restore those command-line flags. Add them to the resume command yourself. The matching flags are `--mcp-config`, `--plugin-dir`, `--add-dir`, `--settings`, `--fallback-model`, and `--tools`, `--allowedTools` or `--disallowedTools`.

This holds for `claude --continue` and `claude --resume` unless a background session is involved in one of two ways: it is running while you reopen it, or it has stopped and you resume it with `--bg` and its full session ID. Leave launch flags off in both situations.